Signing in once through the browser can serve several Anthropic tools, though not every program. Code that looks up `ANTHROPIC_API_KEY` for itself won't work from the login. An SDK client built as plain `Anthropic()` does work, as does any further command of the `ant` CLI. Claude Code and the Claude Agent SDK join in too, unless `CLAUDE_CONFIG_DIR` points to a directory with a profile of its own (`claude-code-` followed by eight characters). What these tools are finding is the OAuth profile stored by `ant auth login`.